**Confirming crashes instead of only reading code**

Reading C source lets an agent reason about memory corruption, but confirming a crash means compiling the code with `-fsanitize=address`. That work should happen only in a locked-down container, which is why the Claude Cookbook vulnerability detection notebook leaves it out and keeps these read-only Python Claude Agent SDK options:

```python
allowed_tools=["Read", "Grep", "Glob"],
disallowed_tools=["Bash"],
```

A team moving the agent to production, with such a container in place, would gain crash confirmation by putting `"Bash"` in `allowed_tools`.